**Usage rows without a model**

A usage row whose `model` is `null` can surprise code migrated from Claude's legacy Usage and Cost API, whose usage report left code execution out. That is how code execution appears in the beta Usage and Cost Analytics API. Counting calls, which the legacy API didn't support, is now possible on the usage and cost endpoints alike through the `requests` field. Usage rows additionally carry a token total named `total_tokens`.